Every email that reaches a bike-repair chain's shared inbox is forwarded to an agent, and linked photos or PDFs go along as web addresses. The developer left web tools off on the self-hosted Claude Managed Agents server and assumed that no outside site could be contacted as a result.

That assumption misses one path. The server's web and MCP settings do not apply to images and documents that a message sends by URL. The Claude API can fetch them from any site, even when web tools are off, and the URL itself can carry data to the site it names. Since anyone can email the shop, these messages come from untrusted sources. The forwarding code should check each URL in such a message before sending it to a session.